**Q: Has anyone actually compared Opus and Sonnet head to head on security investigations, with costs?**

Doppel, a platform that defends against phishing and other social engineering attacks, did so in a deep-pivoting test from October 5 to 14, 2026. Pivoting means taking something unique to a threat actor, such as a phone number, phishing kit or dedicated server, and using it to find related sites and infrastructure. The team ran Claude Opus and Claude Sonnet on the same stream of alerts. According to Anthropic's case study on Doppel, each Opus run cost about twice as much as a Sonnet run but found about three times as many distinct domains. As a result, each domain Opus found cost about 30% less.